**`resumption_token_invalid`**

`resumption_token_invalid` is one of the codes that Resumable Messages, a Claude Platform beta, places in `error.details.error_code` of a 400 `invalid_request_error` response. It has two causes: the resumption token is malformed, or Anthropic didn't issue it. The fix is to send the token unchanged, exactly as the API returned it.